The advisor tool on the Claude API, enabled with the beta flag `advisor-tool-2026-03-01`, pairs two models in one agent. A cheaper model serves as the driver and does the legwork, while a more capable model, the advisor, stays on call. When the driver can't confidently complete a task, it consults the advisor. The more capable model's rates, such as Opus rates, are then paid only on the turns that need high intelligence.